`request-id` and `x-amzn-requestid` both appear on responses from Claude Platform on AWS, and each serves a different lookup. The first is the Anthropic request ID. It is the secondary identifier on this platform and belongs in Anthropic support tickets. The second is the AWS request ID, which is primary and is indexed in CloudTrail, so CloudTrail lookups use it. An SDK user reads `x-amzn-requestid` through the SDK's raw-response accessor, such as `with_raw_response` in Python.